A message naming `CMA_DOCKER_SOCKET` in the workers' log of a self-hosted Claude Managed Agents Compose stack means a worker exited because it couldn't reach the Docker daemon's socket. You see that log with `docker compose logs sandbox`. Set `CMA_DOCKER_SOCKET` in `.env` to your daemon's socket path, then apply the change from the terminal you keep for Compose commands:

```bash
docker compose up -d
```